`The block is bound to a different conversation` is the message on a 400 error that Claude Fable 5.2 returns when something ahead of a thinking block has changed since the model produced that block. Code that builds its own requests avoids it by keeping `system` and `tools` fixed, only adding to `messages`, and returning every assistant turn exactly as received, with all blocks in order. The mechanism behind the error is the prefix check. If your code constructs `messages` itself, run the migration guide's prefix check test when moving from Claude Fable 5.1.